**Reading `usage.speed` after a Claude API refusal fallback**

In a Claude API response, `usage.speed` names the speed that ran, which matters when a request is sent with fast mode (`speed: "fast"`) and a refusal may hand it to a fallback model. Streaming weakens the field. Its value comes from the first event of the stream and stays unchanged afterward. Should a fallback model take over partway through, `usage.speed` still shows that first value, and the API offers no other field with the later model's speed.